**`repositories` and `read_only_repositories` must travel together to switch access**

`repositories` (C#, Go: `Repositories`) lists a Bundle's write access, and `read_only_repositories` (Java, PHP: `readOnlyRepositories`; C#, Go: `ReadOnlyRepositories`) lists its read-only access. Moving a repository between the two levels in the Claude Tag API (beta, Claude Enterprise only) takes both lists in the request. Sent alone, `repositories` returns `400` with `repository_read_only` if an added entry covers a read-only repository. Sent alone, `read_only_repositories` returns `400` with `repository_writable` if an added entry names one that has write access.